**`open_telemetry=False` versus `propagation`**

`open_telemetry=False` and `propagation` switch off different parts of the Anthropic SDK's OpenTelemetry support. The first stops spans for a single client, which suits an application where another library already traces the SDK. In Python:

```python
quiet_client = Anthropic(open_telemetry=False)
```

Turning off `propagation` removes the trace context and baggage headers from requests, and the SDK goes on emitting spans. Use it when your HTTP client instrumentation already sends those headers. Every SDK except C# offers `propagation`.